**Where the stop strings go in a Bedrock request to Claude**

To make Claude halt when it generates particular text, Python code that calls `client.converse(**params)` on Amazon Bedrock has to place a list of those strings in the request. The list is nested in the same dictionary that holds the temperature setting, under the `inferenceConfig` key of `params`:

```python
"inferenceConfig": {
    "temperature": temperature,
    "stopSequences": stop_sequences
}
```

In this fragment from Claude Academy's Claude with Amazon Bedrock course, `stop_sequences` is the Python variable holding the list, and the request field that receives it is named `stopSequences`.